Handoffs from one skill to another, together with the records kept by the dashboards and by the plant setup, are covered by 11 contracts in Anthropic's plugin for plant work. Those contracts accompany 12 atomic skills and 5 chains, which add up to 17 skills in total. These counts describe version 1.0.3 of Claude for Manufacturing.